**`workflow_run_id` and the thread name on `session.thread_created`**

`workflow_run_id` on a Claude Managed Agents `session.thread_created` event holds the id of the workflow run that created the thread. For every thread that a workflow run did not create, the field is `null`. The thread name supplies another clue: `anthropic.advisor` marks the start of an advisor consultation. The same event type also fires when a subagent thread is spawned in a multiagent session.